**Q: When does the whole `SKILL.md` get loaded? Any size guidance?**

In Agent Skills, the full `SKILL.md` body enters the context when the skill is activated, which happens when the model decides that the skill is relevant. This is tier 2, the instructions tier, of the three-tier loading strategy called progressive disclosure. Until activation, the model has only the skill's name and description, which were loaded at session start as part of the tier 1 catalog.

The recommended size for the tier 2 instructions is under 5000 tokens. That figure is a recommendation. Supporting files such as scripts, references and assets belong to tier 3 and are loaded separately, when the instructions reference them.